**Code review: the agent loop for a parallel Claude team**

The change under review edits `run_agent`, the Python tool-use loop from the Claude Cookbook's multi-agent latency notebook, which calls the Messages API for a lead agent and its helpers.

**Raising `max_tokens`.** The patch lifts the limit well above 16000 on a plain `client.messages.create` call. The notebook holds it at `max_tokens=16000` because the SDK rejects large non-streaming requests. A higher limit calls for streaming.

**Removing `cache_control`.** Please restore the top-level `cache_control={"type": "ephemeral"}`. It enables automatic prompt caching, which matters for agents whose history fills up with tool results. Keep `output_config={"effort": EFFORT}` next to it, and keep `metadata={"user_id": USER_ID}` conditional on a user ID being set.

**Running tool calls one at a time.** The original runs every tool call from a turn concurrently and attaches waiting messages from other agents to the last result:

```python
results = await asyncio.gather(
    *(call_tool(hub, clock, name, b, dispatch) for b in calls)
)
results[-1]["content"] += hub.drain(name)
messages.append({"role": "user", "content": list(results)})
```

Here `hub` holds each agent's inbox, and `call_tool` returns `{"type": "tool_result", "tool_use_id": block.id, "content": out}`. Please go back to this form.

**Re-raising every exception.** A failing helper should not bring the team down. The original handles the two roles differently:

```python
except Exception as e:
    hub.status[name] = "crashed"
    final = f"[{name} crashed: {e!r}]"
    log(hub, clock, name, final)
    if report_to is None:
        raise
```

A helper has `report_to` set, so its crash message is delivered to the lead as its final report. The lead has none, so its error propagates.

**Dropping the turn cap.** Keep the default `max_turns=40`; an agent that reaches it returns a "stopped after max_turns" message.